A legacy service that nobody clearly owns is typically unpatched as well, which is the case for shutting down systems that are no longer used. Services that stay in operation should expose as little as possible, with default-deny network ingress and no more API surface than is really needed. Both steps cut down what there is to attack, and both are recommended by Anthropic in "Preparing your security program for AI-accelerated offense."